**`/claude-api cost-optimize` and `/claude-api latency-optimize` in Claude Code**

`cost-optimize` (Claude Code v2.1.247 or later) profiles where a project's Claude API spend goes. It then proposes savings one change at a time, drawing on options such as prompt caching, trimming unneeded input and output tokens, batch processing, effort and model choice.

`latency-optimize` (v2.1.319 or later) finds where the time goes in existing Claude API code and proposes changes that reduce how long people wait. Both are subcommands of the bundled `/claude-api` skill.

```text
/claude-api cost-optimize
/claude-api latency-optimize
```